An unreachable API and a timed-out request are related failures in the Anthropic Python SDK, and code can still tell them apart. A timeout raises `APITimeoutError`, which is a subclass, so its `except` clause goes first. Failure to reach the Claude API raises the broader `APIConnectionError`. The underlying exception is kept in the `__cause__` attribute for diagnosis.

```python
import anthropic

client = anthropic.Anthropic()

try:
    client.messages.create(
        max_tokens=1024,
        messages=[{"role": "user", "content": "Hello, Claude"}],
        model="claude-opus-5-6",
    )
except anthropic.APITimeoutError as error:
    print("timed out:", error.__cause__)
except anthropic.APIConnectionError as error:
    print("unreachable:", error.__cause__)
```